**Decision guide: what varies by model and runtime in commerce-agents**

Several presentation details in anthropics/commerce-agents depend on the model and on the path that runs the tools. The commerce-ui-tools skill describes each case.

**If the agent runs on one of the 5.5 models,** the reply's text is the last round of the turn, and that round makes no tool call. The skill's reason is that the 5.5 models return text written beside a tool call as a thinking block, and no host shows those.

**If the agent runs on an earlier model,** text precedes the components. The turn closes on a round of clean components accompanied by `present_suggestions`, the tool that carries suggestion chips. The relevant names are `close_on_presentation` and `round_closes_turn`, the latter in `commerce_common/turn.py`.

**If that earlier model runs on an Agent SDK runtime,** the close happens through a `PostToolBatch` hook, `close_on_presentation_hook` in `commerce_common/agent_sdk.py`.

**If the host uses an Agent SDK runtime at all,** it should look for component payloads in `result.ui`, where they are returned together after the turn. The executor is unchanged. In the event stream, by comparison, `outcome_events` marks each `ui` event with its call id as `stream_id` and follows it with a `tool_result` reporting `ok`, `error`, or `blocked`.

**If the host wants an activity line,** it relies on the `status` argument that non-presentation tools may take first (`with_status` in `commerce_common/execution.py`, explained once in the prompt by `status_rule`). These few words for the person waiting are dropped by the executor before the call runs and emitted by the runtime as the `tool_call` event's `label`, which the web layer shows.

**If the tools come from the MCP servers,** they are built without the `status` argument.